`getSessionUsage(sessionId)` is a sample function in the Zoom plugin's minutes-calculation guide (anthropics/knowledge-work-plugins). It sends a GET request to the Video SDK session endpoint with an `Authorization: Bearer` access token header, then reads `session_name`, `start_time`, `end_time`, `duration` (the total session minutes) and `participant_count` from the response.

```javascript
const axios = require('axios');

async function getSessionUsage(sessionId) {
  const response = await axios.get(
    `https://api.zoom.us/v2/videosdk/sessions/${sessionId}`,
    {
      headers: { 'Authorization': `Bearer ${accessToken}` }
    }
  );
  
  return {
    sessionName: response.data.session_name,
    startTime: response.data.start_time,
    endTime: response.data.end_time,
    totalMinutes: response.data.duration, // Total session minutes
    participantCount: response.data.participant_count
  };
}
```